Ravi keeps his configuration in a dotfiles folder and links everything from there. He did the same with a Claude Code plugin he maintains in a local marketplace, and the plugin stopped loading with this message:

```text
Plugin not loaded: its manifest /home/user/my-marketplace/my-plugin/.claude-plugin/plugin.json was not read, because it resolves to /home/user/dotfiles/my-plugin/.claude-plugin/plugin.json, outside the plugin directory and its marketplace directory
```

When the reason names the place where the manifest resolves, either the `.claude-plugin` folder or `plugin.json` itself is a symlink leading there. In Ravi's case the folder links out of both the plugin and the marketplace, so Claude Code can't confirm that the manifest is inside either one and loads nothing from the plugin. As maintainer, he replaces the link with a copy of what it points to.